**`sandbox.allowAppleEvents` setting in Claude Code**

`sandbox.allowAppleEvents` is a Claude Code setting for macOS that was added in version 2.1.181 on June 17, 2026. It lets sandboxed commands, meaning commands that run inside the Claude Code sandbox, send Apple Events. The setting was released as opt-in, so a user has to choose it before sandboxed commands get that ability.